**Decision guide: keeping your website out of Claude web search**

Claude can search the web and use what it finds in its outputs. A site owner who wants material excluded has several options, and the right one depends on the content and on whether it needs to stay online.

**Does the content still need to be published?** If not, delete it. Of all the methods, removal from your site is the best way to make sure the content won't appear in Claude outputs that come from a web search. It works for every content type.

**Is the content confidential or private?** Put it behind a password so that only authorized users can reach it. Password protection applies to all content types and also keeps the material out of Claude outputs that rely on web search. When the content has already appeared, the password removes it from the search results eventually, so expect a delay.

**Is the concern images or video?** Add rules to robots.txt, the file that tells crawlers what they may fetch, and block the media files there. This works because Anthropic's search partners index only the images and videos that their bots are allowed to crawl. The robots.txt method of blocking partner crawlers applies to images and video.

**Should the site stay up while being blocked from Claude web search?** Disallow Anthropic's bots. Anthropic publishes instructions for doing this, and the option applies to all content types.